**Shape of an image block in MCP**

*MCP image content: which fields, which required?*

`ImageContent` in the Model Context Protocol 2026-07-28 schema describes an image provided to or from an LLM. The required fields are `type: "image"`, `data` (the image as a base64-encoded string) and `mimeType`. The optional ones are `annotations` and `_meta`.

Here is a PNG with annotations, which are optional hints that a client can use to decide how an object is used or displayed:

```json
{
  "type": "image",
  "data": "<base64>",
  "mimeType": "image/png",
  "annotations": {
    "audience": ["user"],
    "priority": 0.9
  }
}
```

In this example `audience` marks the user as the intended viewer, and `priority` is 0.9 on a scale where 1 is most important and 0 is least. Supported image types may differ between providers.